**A 503 means the server did nothing, right? So my Claude Tag Bundle's repository list should be unchanged.**

That assumption doesn't hold for the Claude Tag API, a beta for Claude Enterprise organizations only. After a `503` on a Bundle's repositories, the API might have stored part or all of your change. The cause there is that GitHub failed or refused Claude's requests, or that Anthropic couldn't complete a check.

A `503` on a Bundle's plugins has different causes: Anthropic couldn't read the list or couldn't complete a check. In that case too, the change might have been stored. For either list, read it again to learn the actual state before you decide whether a retry is needed.